**Clear attestation: what it removes**

**Clear attestation** on the Security posture page in claude.ai deletes the attestation's comment, including a comment that you cannot see. The deletion cannot be undone. Clearing also ends an attestation that is still in effect. Afterward, the page does not always offer a way to attest on that control again, so a cleared attestation cannot always be replaced with a new one.